**`judge_model` and `judge_usage` in a case's cost**

`judge_model` and `judge_usage` add a grading model's share to the cost of an eval case in `/claude-api hillclimb`, the loop that tunes a Claude-powered app round by round. When both keys are present on a `results.jsonl` row, the case costs `model` × `usage` plus `judge_model` × `judge_usage`. A row without them costs `model` × `usage` alone. For that product to be right, `model` has to be recorded from the response rather than from config, which keeps a model swap from carrying a stale rate into the figure.